**Impact of `add-imap-uid.sql` on existing and new emails**

The `add-imap-uid.sql` migration in the email-agent demo of the anthropics/claude-agent-sdk-demos repository affects old and new rows of the `emails` table differently. Emails that were already stored when the migration ran have `NULL` for `imap_uid`, the column for IMAP server UIDs. New emails synced after the migration have their UIDs populated in that column.